**`content` and `path` in the Create a Memory body on Google Cloud**

`content` and `path` are the two fields of the JSON body for Create a Memory, a beta Claude API endpoint, when it is called on Google Cloud (Anthropic managed). `content` holds the new memory's UTF-8 text, up to 100 kB (102,400 bytes), and `""` creates an empty memory. `path` gives the memory's case-sensitive location in the memory store and starts with `/`.

```json
{
  "content": "content",
  "path": "/P"
}
```

The direct Claude API takes a body with these same two fields.